"Flag anything you're not confident about" is a phrase to add to a Claude Cowork prompt, for example when building a /manager-review skill, so that you know where to look first when reviewing the draft. A second practice for a better draft is supplying an example. Drop one you like into the working folder, and Claude matches its structure and voice.